Three people at a tutoring marketplace want different things from the new message router. The finance lead watches the bill, the support lead is tired of payment questions landing in the scheduling queue, and the product manager wants tickets assigned right after they arrive.

Their concerns match the three factors that decide which Claude model to use for ticket routing: cost, accuracy and response time. The developer trades these against one another.

On cost and response time, Claude Haiku 5.5 (`claude-haiku-5-5`) leads the current models, being the fastest and most cost-effective, and at `low` effort it handles simple, high-volume classification. The larger Sonnet model becomes worth considering when the tickets demand deep subject matter expertise, involve a large volume of intent categories or need complex reasoning. Short messages about lessons and payments point toward Claude Haiku 5.5 on the Claude API.